**I removed `thinking` because it's the default, and my summaries vanished**

*Someone told me Opus 5+ thinks adaptively with no config, so I deleted the whole `thinking` argument. Now the reasoning log is blank. Were they wrong?*

They were right about the mode, but deleting the argument also dropped your display setting. On Claude Opus 5+ and Sonnet 5+, omitting `thinking` gives adaptive thinking with `display` at its default, omitted, so the thinking text is empty. A summary has to be requested explicitly. In the Anthropic Python SDK:

```python
with client.messages.stream(
    model="claude-opus-5-6",
    max_tokens=64000,
    thinking={"type": "adaptive", "display": "summarized"},
    messages=[{"role": "user", "content": "Review this design"}]
) as stream:
    for event in stream:
        if event.type == "content_block_delta" and event.delta.type == "thinking_delta":
            print(event.delta.thinking, end="", flush=True)
```

On Claude Opus 5.6 and Claude Sonnet 5.6, each summary arrives only once its thinking block finishes.